An integration engineer at a consulting firm sees his nightly job log "403" when it reads a Slack workspace's Claude Tag settings. The log keeps only the status number, so every refusal looks the same.

Get Slack Workspace, the beta Claude API endpoint at `GET /v1/organizations/claude_tag/slack_workspaces/{id}`, has four specific errors that all use HTTP status 403. They are told apart by `error.details.error_code` in the response body:

- `api_key_scope_missing`
- `claude_tag_writes_not_enabled`
- `compliance_configuration_restricted`
- `organization_level_scoped_api_key_required`

His job should parse the body and log that code next to the status. It also needs a fallback branch, because this endpoint, like any method of the Claude API, can return the general HTTP errors as well as these four.